Halfway through editing an episode, a podcast producer asks the studio's assistant to level the audio again, as it did ten messages earlier. The developer has written code that tracks which functions Claude found and pastes their schemas into later prompts, for fear that they would be forgotten.

That bookkeeping can go. With the Claude API's tool search tool, a search returns `tool_reference` blocks, which are pointers to discovered tools:

```json
{ "type": "tool_reference", "tool_name": "normalize_loudness" }
```

The API expands these blocks into full definitions throughout the conversation history, so Claude can call `normalize_loudness` in a later turn without another search. The application never expands a reference itself. It keeps the earlier assistant content unchanged, including the `tool_search_tool_result` block, and sends the same `tools` array on each request, with the search tool and every `defer_loading: true` definition in it.